**Who does what with a workflow run's threads: client, agent and server**

Dynamic workflows in Claude Managed Agents (beta on the Claude API, Claude Platform on AWS, and Claude Models on Google Cloud (Anthropic managed)) let an agent start a *workflow run*: a program, executed in the background, whose agents work in session threads. Three parties handle those threads.

**Your client observes and answers.** Listing, reading and streaming work as they do for any child thread. When a thread's tool call needs a reply, you give it from the primary stream, which is the session's event stream. That stream also carries `session.thread_created`, `session.thread_status_running`, `session.thread_status_idle` and `session.thread_status_terminated` for the run's threads. To see a thread's message events, open that thread's own stream.

**The agent stops the run and explains it.** To halt the threads, ask the agent to stop the run. The agent can also show the program that it wrote. Wait for the run to end and for the session to be `idle`, then send a `user.message` such as:

```text
Print the workflow that you started the run with, word for word, in one code block. Do not start another run.
```

**The server cleans up and notifies.** It sends thread webhooks for a run's threads exactly as it does for other child threads. It also archives them, so no cleanup job is needed on your side. The latest point for archiving is the end of the run, and a thread can go sooner, after it returns its result or the run has finished with it. A thread that is still running or waiting on your client then is stopped before it is archived. Archived threads stay listed with status `terminated`.